**Q: Where do MCP servers and skills get attached in Claude Managed Agents? My guess was the environment.**

They belong to the agent. In Claude Managed Agents, currently in beta, the agent is the reusable definition that bundles five things: the model, the system prompt, the tools, the MCP servers (connections to external tool providers) and the skills. The environment has a separate job, which is configuring where sessions run. You create the agent a single time, and each session that should use it refers to it by ID. If ten sessions all need the same MCP servers and skills, one agent definition covers them, and each session points to that agent's ID.